# The task and Code surfaces in Claude Desktop on 3P

Administrators of Claude Desktop on 3P (third-party) control the app through managed configuration keys. Three boolean keys decide which kinds of work people can reach.

**Tasks.** `coworkTabEnabled` appears in the app as "Allow tasks". It defaults to `true`, has existed since version 1.9659.0, and lets Claude take on longer work such as research, analysis and documents. The key is deprecated. It is accepted until December 17, 2026, and `desktopHome` is its replacement.

After that date, the effect of a leftover `coworkTabEnabled` depends on the installed release. Releases that follow 4.4212 and its hot fixes will ignore the key, and earlier releases go on reading it. On the releases that ignore it, two things change. People who had only Code will get the Claude tab too, unless `desktopHome` is set to off. A device profile that holds nothing but settings past their deprecation date will have no effect, as if it were not installed.

**Code.** `isClaudeCodeForDesktopEnabled`, labelled "Allow Code", enables Code, the surface where Claude writes and runs code. Its default is `true`, and it dates from version 1.2581.0.

**The iOS Simulator inside Code.** `iosSimulatorEnabled` ("Allow the iOS Simulator", since 19.9903.0) shows the iOS Simulator in Code on macOS 15 or later with Xcode. Claude's simulator tools build and run apps outside Code's sandbox, and both screenshots and app debugging data go to the organization's model provider.

| Key | Name in the app | Since |
| - | - | - |
| `coworkTabEnabled` (deprecated) | Allow tasks | 1.9659.0 |
| `isClaudeCodeForDesktopEnabled` | Allow Code | 1.2581.0 |
| `iosSimulatorEnabled` | Allow the iOS Simulator | 19.9903.0 |